**AI for law firms and professional services**

Contract analysis, due diligence, compliance and litigation are four areas of legal and professional work targeted by a domain-specific AI product in the Powered by Claude directory, claude.com's curated list of businesses that use Claude. Its customers, according to its own listing, include global law firms and Fortune 500 enterprises. The product that aims to streamline these four kinds of workflow is Harvey.